Files kept on a Windows network drive became reachable by Cowork's shell commands and document processing on 2026-08-04, for third-party (3P) deployments of Claude Desktop. Version 1.25927.0 achieved this by mounting mapped network drives into the Cowork sandbox. Users who had tried to add such a folder partway through a session, and had been told to use the folder picker, saw that rejection fixed in the same version.